**JSON parses cleanly in my editor, so our Safety Case response is good to upload, yes? Some reviewers write theirs from Windows machines.**

Parsing isn't enough. In Enterprise Frontier Safeguards (beta), the response file that answers a Safety Case has file-level rules too. A byte order mark at the start makes it invalid, and Anthropic then treats it as no response. Windows PowerShell 5.1 adds that mark, so inspect anything your reviewers produced with it.

Three more checks apply. The file must be plain JSON of 256 kB or less, no key may appear twice, and the object must use your bucket's default encryption. Anthropic doesn't tell you when a file is invalid, so run these checks before the upload.